A biology lab manager who writes a little code wants to package a helper for Claude Code, but she has never built one and wonders where the smallest working model lives. She can find it in the anthropics/claude-plugins-official repository on GitHub. Inside the plugin-dev plugin there is a skill called plugin-structure, which gives guidance on Claude Code plugin architecture and directory layout and ships three complete example plugins. One of them is `minimal-plugin.md`, stored at `plugins/plugin-dev/skills/plugin-structure/examples/minimal-plugin.md`. The skill's README describes it as the simplest possible plugin, and the file itself opens with "A bare-bones plugin with a single command." That sample plugin is named hello-world. Because it holds only one command and a minimal manifest, she can read all of it before starting her own.